A developer building a warehouse inventory assistant has self-hosted Claude Managed Agents running on a laptop through Docker Compose. She wants her command-line requests to reach that local server, and she isn't sure which of the two keys in her `.env` file to send.

The `ant` CLI takes its target from two environment variables. From the release's `compose` directory, where `.env` lives, she runs:

```bash
export ANTHROPIC_BASE_URL=http://127.0.0.1:8400
export ANTHROPIC_API_KEY=$(grep '^CMA_SERVER__API_KEY=' .env | cut -d= -f2)
```

The variable name invites a mistake. For `ant`, `ANTHROPIC_API_KEY` holds the server API key, stored in `.env` as `CMA_SERVER__API_KEY`, which is the key that applications send to the self-hosted server. Her Claude API key is a different secret that the server itself uses for model calls. Without these two variables set, `ant` calls the hosted service.